**Q: SAP CAP MCP Server: just one tool, for searching docs, right?**

No, there are two. The Claude marketplace listing for the SAP CAP MCP Server names these tools:

- `search_model`
- `search_docs`

Documentation search is therefore only half of what is listed. The server is meant for AI-assisted development of SAP Cloud Application Programming Model (CAP) projects, and its description says that it "Enables searching CDS models and CAP documentation." The two tool names line up with those two search targets, one referring to the model and the other to the docs. No other tools appear in the listing's tool list beyond `search_model` and `search_docs`.